# Troubleshooting lookup: where the Zoom Video SDK reports success and failure

When something goes wrong in a Windows app built on the Zoom Video SDK, the news usually arrives in a method of `IZoomVideoSDKDelegate`, the SDK's callback interface. The names below come from the delegate reference in the Zoom plugin of anthropics/knowledge-work-plugins.

**A share does not appear.** Check that the subscription uses the `IZoomVideoSDKShareAction* shareAction` passed to `onUserShareStatusChanged`. `onFailedToStartShare` means the share failed to start, and `onShareCanvasSubscribeFail` means the subscription failed. Changes of content type and size arrive in `onShareContentChanged` and `onShareContentSizeChanged`.

**The connection looks poor or blocked.** `onUserVideoNetworkStatusChanged` covers video, `onUserNetworkStatusChanged` covers one `ZoomVideoSDKDataType`, and `onUserOverallNetworkStatusChanged` covers overall status. `onShareNetworkStatusChanged` exists but is deprecated. Proxy events use `onProxyDetectComplete` and `onProxySettingNotification`, and a failed certificate check uses `onSSLCertVerifiedFailNotification`.

**An incoming live stream call needs checking.** Read `bSuccess`, the first parameter of all five responses. The bind, unbind, start and stop responses share one shape, and the status response passes a list instead of a key ID. `onLiveStreamStatusChanged` separately reports live stream status changes.

```cpp
void onStartIncomingLiveStreamResponse(bool bSuccess, const zchar_t* strStreamKeyID) override {}
void onIncomingLiveStreamStatusResponse(bool bSuccess,
                                        IVideoSDKVector<IncomingLiveStreamStatus>* list) override {}
```

**A control or recording step stalls.** Handlers arrive in `onCameraControlRequestReceived` (`IZoomVideoSDKCameraControlRequestHandler*`), `onRemoteControlRequestReceived` (`IZoomVideoSDKRemoteControlRequestHandler*`) and `onCloudRecordingStatus` (`IZoomVideoSDKRecordingConsentHandler*`). Outcomes arrive in `onCameraControlRequestResult` through `isApproved`, and in `onRemoteControlStatus`, `onRemoteControlServiceInstallResult` and `onUserRecordingConsent`.